**My company already uses the Claude Console. When I sign up, do I have to make my own account first, or can I get into the company one?**

You can go straight to the company one if your organization has turned on organization discovery. This Claude Console feature lets you find and join your company's existing Console organization when you start the sign-up flow with a business email address. You don't need to create a personal account instead.

What happens next depends on how the organization is configured: you either send a request to join or get added automatically. An Admin has to enable discovery before it works, and it isn't available to organizations that have single sign-on (SSO) enabled.